**Why Claude may not read a folder that is already on a project**

Sometimes a folder is on a project, yet Claude doesn't read it during a Chat conversation in Claude Desktop on third-party (3P). One cause is the folder's origin: an import placed it there, or it dates from before Chat could read folders. For either case, the user adds that folder to the project once more. Any folder follows the same two steps to become readable: it is added to the project in Claude Desktop, and a new conversation is started.